Once a year, a theater company's developer assembles a season retrospective. This time she wants to include the box-office recaps that a recurring Claude job writes each week, and she intends to fetch all of them in June.

Waiting until June is risky. The job is a Cowork scheduled task, and its owner can delete it on any day. Deleting it deletes the sessions that its runs started, and the Compliance API cannot recover them afterward.

The fix is a regular export. In a Claude Enterprise organization, the Compliance API's remote session list returns cloud runs of Cowork scheduled tasks. Her script should list those sessions on a schedule, retrieve each transcript she must keep, and store it in the company's own system. It authenticates with a Compliance Access Key holding `read:compliance_user_data`; an Admin API key (`sk-ant-admin01-...`) gets 403 Forbidden on these endpoints.